**Q: If the MCP Governance Working Group reaches consensus on a big change, like restructuring the contributor ladder, is it final?**

No, consensus in the group isn't enough for that. In the Model Context Protocol project, three kinds of change require Core Maintainer approval: material governance changes, content revisions to the Code of Conduct, and structural changes to the contributor ladder, the set of tiers through which contributors advance. Approval follows the route given in the Authority & Decision Rights table of the Governance Working Group's charter. Restructuring the ladder is a structural change, so it needs that approval. Editorial revisions to governance docs the group stewards, such as typo fixes, land autonomously, except on externally owned pages and charter pages gated by CODEOWNERS, where the group only proposes changes.